**Q: Three candidates are on my desk for our Claude Enterprise MCP tunnel: a subordinate CA, a commercial root that browsers trust, and a root we'd create from scratch. Which one should I pick?**

Pick the one you create, as long as it is private, self-signed, and dedicated to the tunnel. That is what an MCP tunnel in Claude Enterprise asks for when you bring your own certificate authority (CA).

The other two are the wrong type. A subordinate CA, also called an intermediate CA, is not a self-signed root. It uploads without an error, but each request fails when the tunnel has no other CA. The commercial root is publicly trusted, so Anthropic refuses it. For the new root's key, use ECDSA P-384.